`.gitattributes` files are checked when a repository is validated for the Claude plugin directory. The attributes `export-ignore` and `export-subst` must be absent from every `.gitattributes` file. The `filter` attribute, Git LFS included, and other attributes that rewrite file contents must be absent from `.gitattributes` files in three places: the repository root, above the plugin folder, and inside the plugin folder (the folder containing `.claude-plugin/plugin.json`). A violation stops validation with **Couldn’t validate that repository**.